Yesterday Ingrid, a data engineer, spent an hour in Claude Code tracking down a flaky pipeline test, and twice corrected how Claude formatted her SQL. She wonders whether she must write all this into a notes file so the knowledge is not stuck in one conversation.

Claude Code's auto memory covers this kind of information. It holds learnings and patterns that Claude writes itself, without the developer authoring them. Typical contents are build commands, debugging insights and preferences discovered from corrections. The cause of Ingrid's flaky test is a debugging insight, and her SQL style is a preference revealed by her corrections.

Auto memory is one of two complementary memory systems in Claude Code. The other is CLAUDE.md files, which the developer writes and checks into source control. Rules that Ingrid wants to define herself, such as coding standards or workflows, belong in CLAUDE.md.